A ticket at a moving-company quote site reads "find the client library method for Claude account login." The assigned developer should rewrite it, because no such method exists.

No SDK covers `auth.claude.com`, so an integration with Sign in with Claude calls it over HTTP. The Python examples need two packages, `httpx` and `authlib`, and begin like this:

```python
# Needs httpx and authlib
import httpx
from authlib.oauth2.rfc7636 import create_s256_code_challenge

AUTH = "https://auth.claude.com"
REDIRECT_URI = "https://app.example.com/claude/callback"
```

`AUTH` is the base for endpoint addresses such as `https://auth.claude.com/oauth/authorize`. `REDIRECT_URI` is where the browser returns after the user approves, so replace the example with your app's own. The `authlib` import computes the required PKCE code challenge. Sign in with Claude is a Beta Service, and its endpoints and parameters can change.